Members of an organization can approve a change-making connector tool in Cowork once, and let later uses go through automatically, when the organization has the "Always allow" option for connector tools turned on. Read-only connector tools fall outside this setting. Turning the option on leaves a record in the Claude Compliance API activity feed (`GET /v1/compliance/activities`), and the type of that record is `org_cowork_mcp_always_allow_enabled`.